Olu leads an observability team and wants to see his developers' coding-assistant activity in the dashboards the company already runs. His first idea is a nightly script that gathers files from each laptop, and he also wonders whether the data would have to pass through a vendor.

Claude Code in the terminal can send the data itself. An admin fills in **OTLP endpoint** in the Enterprise Admin Console with the address of the organization's OpenTelemetry collector. Claude Code then sends OpenTelemetry data directly from each developer's computer to that collector, not through Anthropic.

The data includes metrics and logs, plus traces if **Export traces** is on. Prompts, responses, tool details, tool content, and raw API bodies go only if the admin selects them under **Content capture**; selecting prompts sends responses too, and raw API bodies include prompts, responses, and tool content.